Sometimes a tool call in a Claude Messages API conversation is still running and no other work can proceed until its result arrives. The tool that the model calls in that situation is the wait tool, with type `wait_20261101` and name `wait` in the `tools` array. The pause happens in the calling application, not on the API side, so the application picks the moment for its next request.

```json
{
  "tools": [
    {"type": "wait_20261101", "name": "wait"}
  ]
}
```